**Q: Which Zoom OAuth scope lets an app pull meeting reports, like who attended and how the polls went?**

That is `report:read:admin`, a classic OAuth scope (a named permission that a Zoom app requests). The classic scopes reference in the `oauth` skill of the Zoom plugin for Claude, in the anthropics/knowledge-work-plugins repository, describes it as "View report data". Its meeting-related APIs are:

- Get meeting reports
- Get meeting detail reports
- Get meeting participant reports
- Get meeting poll reports
- Get meeting Q&A report
- Get meeting survey report
- Get a meeting activities report
- Get history meeting and webinar list

Attendance falls under the participant reports and poll results under the poll reports, so this one scope is associated with both.